The `input` object is a required part of a Zoom AI Services Scribe batch job, submitted with `POST /aiservices/scribe/jobs`. The Zoom plugin's Scribe API reference in Anthropic's knowledge-work-plugins repository lists its subfields:

```
mode      (SINGLE, PREFIX, MANIFEST)
source    (S3 in current spec)
uri
manifest
filters.include_globs
filters.exclude_globs
auth.aws.access_key_id
auth.aws.secret_access_key
auth.aws.session_token
```

The three `auth.aws` subfields hold AWS credentials, and `mode` accepts one of the three values shown beside it.